**Which skills come with Create Listing for Etsy?**

There are seven skills in Create Listing for Etsy, a plugin in the Claude marketplace. Two of them create listings from new material: `listing-from-photo` works from a product photo or a few facts, and `digital-listing` covers digital downloads. A third, `copy-a-listing`, makes a new listing from one the seller already has. Two more configure a listing: `add-options-and-sizes` sets up options like size or colour, and `add-personalization` sets up personalization fields. The `missing-facts-check` skill finds the facts a listing still needs before it can be saved as a draft, and `printify-listing` writes Etsy text for a Printify product.